**Q: I want repeated trials in my model sweep. Do I just change the seed each time?**

Only after reading the harness source. The eval-audit-and-sweep guide from the "Picking the Right Model" workshop holds that a sweep is meaningful only if every cell (one model plus its settings) sees the same tasks under the same conditions. That usually means pinning a seed or an explicit task-ID list, and fixing any simulated-user or judge model across all cells. For extra trials you vary the seed, provided you have first confirmed that it perturbs only sampling randomness and not which tasks get selected. When task selection does depend on the seed, keep the seed fixed and rely on the harness's own `--num-trials` option instead.